**A conversation about one limit with two status codes**

Two engineers were comparing logs from an invoice parser that sends JSON output schemas to Claude Opus 5.6. One deployment uses the Claude API and the other uses Vertex AI.

**Mara:** The Claude API deployment got 429s, yet we were far below our request and token limits.

**Tomas:** Per-minute limits are only one cause of a 429 `rate_limit_error`. Reaching the usage tier's monthly spend cap is another. On Claude Opus 5.6 and Claude Sonnet 5.6 there is a third: the organization runs through its share of time for compiling JSON output schemas.

**Mara:** The log shows `schema_compilation_rate_limit_exceeded`.

**Tomas:** That code names the third cause. We can retry later, or send fewer different schemas. We build a schema per customer, so merging them is the place to start.

**Mara:** Then why does Vertex AI show 529s and no 429s?

**Tomas:** The status code depends on the platform. Exhausting compilation time produces a 429 on the Claude API, but a 529 on Vertex AI and on Amazon Bedrock. Those 529s could have this cause.

**Mara:** The Vertex AI deployment uses a single schema, so there is nothing to merge.

**Tomas:** One schema doesn't rule it out. On Amazon Bedrock and Vertex AI the limit is more likely to be hit even with one schema. The same holds with HIPAA readiness or a customer-managed encryption key. In any of those setups the remedy is to send requests more slowly.

**Mara:** So we merge schemas on the Claude API and lower the send rate on Vertex AI.